# Troubleshooting: a weekly Messages API job gets 403 after the allowlist went live

**Situation.** A Claude Platform organization turned on the IP allowlist (beta) on Monday, and the save went through without trouble. On Sunday, a weekly job that calls the Messages API fails with a 403 `permission_error`:

```
Your IP address isn't in this organization's allowed range.
```

**Why the save didn't catch it.** The settings page verifies only the address of the person who is saving. Servers and teammates are not checked. Jobs that run daily or weekly reveal a missing address only when they next run, so they belong in the 403 monitoring that follows a rollout.

**A likely mistake.** The list may name the server's internal network, for example `10.0.0.0/8`. The allowlist works with public addresses only. The entry it needs is the address from which the job's traffic leaves your network.

**Fix.**

1. Find the public address or range that the job's requests exit from.
2. On the Security page of the Claude Console, click **Add entry**.
3. Type the address, or several separated by commas, and press Enter. A single address such as `203.0.113.5` is valid, and so is a CIDR range (a block of addresses written with a prefix length) such as `203.0.113.0/24` or `2001:db8::/32`.
4. Click **Save** and confirm, then allow up to 15 minutes before rerunning the job.

**Limits on the new entry.** An IPv4 range can be no broader than `/8` and an IPv6 range no broader than `/32`. The whole list has room for 1,000 entries at most.